"M&A Diligence — Standard", the default contract-review schema in the tabular-review skill of Anthropic's claude-for-legal repository, assigns one of five types to each column. `verbatim` is used for `counterparty`, `governing_law` and `notices`. `date` is used for `effective_date`. `duration` covers `term`, `termination_notice` and `confidentiality_term`. `currency` covers `liability_cap` and `minimum_commitments`. The remaining columns are `classify`, and each of those comes with a fixed list of options.

```yaml
    - id: liability_cap
      label: "Liability Cap"
      type: currency
      prompt: "Is there a cap on liability? What is the amount or multiplier?"
```